**Q: I'm new to this. In Anthropic's life sciences AI readiness assessment, what separates low from high scores on data governance and AI experience?**

Two dimensions of the Life Sciences AI Adoption Index, part of Anthropic's Enterprise AI Transformation Guide for Life Sciences, cover this. For validated data and IP (intellectual property) governance, a 1–2 means no formal data governance for AI inputs, a 3–4 means data classification in progress with basic access controls, and a 5–6 means validated data sources, clear IP ownership and audit-ready provenance. For AI and ML (machine learning) maturity, the low level is no AI experience beyond exploratory tools. The middle is initial models in production, such as predictive analytics or image analysis, and the top is multiple AI applications deployed across the development lifecycle.